**`PaymentRequiredError` and `PermissionDeniedError`**

`PaymentRequiredError` is the Anthropic SDK class for an HTTP `402`, and `PermissionDeniedError` is the class for a `403`. Apps using linked billing (Claude Platform OAuth, beta) catch them when the Claude API refuses to bill a customer. The names vary by language:

| Language | `402` | `403` |
| --- | --- | --- |
| Python, TypeScript | `PaymentRequiredError` | `PermissionDeniedError` |
| Ruby | `Anthropic::Errors::PaymentRequiredError` | `Anthropic::Errors::PermissionDeniedError` |
| Java, PHP | `PaymentRequiredException` | `PermissionDeniedException` |
| C# | `AnthropicPaymentRequiredException` | `AnthropicForbiddenException` |
| Go | `*anthropic.Error` | `*anthropic.Error` |